# Listing the workspaces of a telemetry destination in the Claude API

A telemetry destination in the Claude API can carry a workspace list, and the endpoint that reads this list is called List Telemetry Destination Workspaces. It is a GET request under the organization part of the API:

```
GET /v1/organizations/telemetry_destinations/{destination_id}/workspaces
```

The path contains a single parameter. `destination_id` is a string that identifies the destination whose list is wanted, and destination IDs take the form `tdst_...`. The value in the path is therefore a destination ID, and the workspaces are what comes back.

Entries are returned newest first, so the most recent entry on the destination's workspace list appears at the top of the first page. Archived workspaces are part of the result. A workspace that shows up in the response is on the destination's list, but its presence does not show whether it has been archived.

The response body has two top-level fields:

| Field | Type | Meaning |
|---|---|---|
| `data` | array of `TelemetryDestinationWorkspace` | The entries on this page, newest first |
| `next_page` | string or null | A cursor for the next page, or null on the last page |

Each response is one page of the list, so `data` holds the whole list only when the first response already has a null `next_page`. Anthropic's OpenTelemetry export guide explains more about choosing the workspaces of a destination.